Guidepoint says that its offering for Claude, a plugin in the Claude marketplace, is powered by the company's in-house team of former investment analysts. In its own words, "we combine institutional-grade quality with the volume needed for decision-critical work." Both points, the makeup of the team and the pairing of quality with volume, are Guidepoint's claims about its expert-knowledge plugin.